# Decision guide: which credential works where you run Claude Code

**Start from what is supported.** Claude Code accepts these authentication types:

- claude.ai credentials
- Claude API credentials
- Microsoft Foundry Auth, Bedrock Auth, and Vertex Auth
- Anthropic profile and Workload Identity Federation credentials
- Claude apps gateway session tokens

**Then ask which surface you use.** Three credential mechanisms have a limited reach: the `apiKeyHelper` setting and the environment variables `ANTHROPIC_API_KEY` and `ANTHROPIC_AUTH_TOKEN`.

| Surface | Helper and the two variables | Authenticates with |
|---|---|---|
| CLI and surfaces that wrap it, including the VS Code extension, the Agent SDK, and GitHub Actions | Apply | Any of the three can be used |
| Claude Desktop | Not called or read | OAuth |
| Claude Desktop running a third-party inference configuration | Not called or read | That configuration's credential |
| Cloud sessions | Not called or read | OAuth |

**If your API key comes from a script, choose `apiKeyHelper`.** The setting runs a shell script of your own that returns an API key. Plan for two behaviors. A script that needs more than 10 seconds causes a warning notice in the prompt bar with the elapsed time, and seeing it regularly is a reason to check whether the script can be optimized. A script that exits with an error, times out, or prints nothing makes requests fail with `Your apiKeyHelper script is failing` within three attempts.

**If your organization manages the machine, check its policy.** When managed settings set `forceLoginMethod` or `forceLoginOrgUUID`, a session that authenticates with the helper or either variable is blocked at startup.